# Decision Guide: What Belongs in a Quarterly Earnings Update

The earnings-analysis skill in the earnings-reviewer plugin of Anthropic's anthropics/financial-services repository includes a best-practices guide. Several of its rules depend on circumstances, and others always apply.

**When should the report go out?** The target is 24-48 hours after earnings. At 5 or more days, the guide says the report loses relevance.

**Did the company give guidance?** If it did, the changes should be analyzed and quantified. If it did not, the report notes the absence explicitly.

**Can forward estimates be skipped?** They cannot. Updated estimates for the current year and for next year are required, with old vs. new shown clearly and an explanation of what changed and why.

**Which comparisons are needed?** Year-over-year comparisons accompany all key metrics, including revenue, earnings per share (EPS) and margins. Quarter-over-quarter comparisons are included where relevant.

**How far should results be broken down?** The content checklist asks for segment, geographic or product breakdowns. It also asks for analysis of operating metrics, naming customers, ARPU (average revenue per user) and units as examples.

**Have similar companies reported?** If so, the update notes relative performance against those peers.

**Is the press release enough?** It is not. The update should also reference management commentary from the earnings call.

**Should company background be included?** The guide warns against spending pages on what the company does and against writing at the length of an initiation report, the kind that opens coverage. The update stays concise and focused on the quarter's results.